**`sts.amazonaws.com` in a Claude Tag AWS role's Allowed hosts**

`sts.amazonaws.com`, the AWS Security Token Service (STS) host, isn't required in **Allowed hosts** for Claude Tag to sign in to a role. The sign-in reaches STS from Anthropic's side. Listing the host lets Claude send its own STS requests, which the first connectivity check relies on. Keeping it there afterward carries a risk: when the connected role is allowed to assume another role, the credentials that AWS sends back can be read inside Claude's sandbox.